**Same-day comparison of Claude API spend, morning versus afternoon. Which endpoint?**

It depends on whether you want tokens or dollars. For tokens, a Console organization can read `usage_report/messages` with hourly buckets, using it for both the morning and the afternoon period.

Dollars need a different endpoint, because no legacy usage or cost report contains today's amounts. Read them from `/analytics/cost`, and wait until its `data_refreshed_at` covers both periods you are comparing. If that timestamp hasn't yet reached the end of the afternoon window, the dollar comparison isn't ready. Whichever measure you choose, take both sides from the same API with the same bucket width.